**`slab/` and `safeguards-data/slab/`: confirming an EFS attach**

`slab/` and `safeguards-data/slab/` are the bucket prefixes to watch after attaching a customer-owned bucket to a workspace under Enterprise Frontier Safeguards (EFS, in beta). New objects arriving under either one confirm that the attach has taken effect. The bucket's `active` status doesn't show this, and neither does reading the workspace back. When another workspace already sends data to the same bucket, new objects aren't evidence for this attach, so ask your Anthropic account team before you send real traffic.